An infrastructure engineer, Wanjiru, runs her company's Claude sessions on its own machines. Late in the month, Claude announces on a GitHub pull request that it has quit watching, citing spending.

This is how PR Steward, the Claude Code feature that watches pull requests, behaves when it runs in a self-hosted environment and its spend reaches the repository's monthly spend limit. The comment begins `Claude PR Steward: I've stopped watching this pull request because this repository has reached its monthly spend limit`.

Wanjiru has two routes. She can ask an Owner of the Claude organization to raise the limit, or she can wait for the first of the month (UTC). Either way there is a second step: she starts PR Steward again in the way that the comment describes.